**`tool_changes` present versus absent**

`tool_changes` is the compaction block field that stores tool changes made in summarized mid-conversation system messages, recorded when the compaction request has the `inline-tools-2026-09-15` beta header. Its presence determines the outcome on the Claude API, for models such as `claude-mythos-5-2`:

- **Present:** the recorded changes are applied on each request that includes the block, and each such request sends the same header.
- **Absent:** the block is accepted, no changes are applied, and you must state them again.

Compaction itself is in beta with `compact-2026-09-04`.